**`$.model.fork` and the prompt cache**

`$.model.fork({ prompt })`, the Claude Code mods API call that sends the current conversation with a mod's prompt at the end, repeats the conversation's last request. Because the start of a fork matches what was already sent, the Claude API serves most of the request from the prompt cache, which stores the beginning of a request for reuse. That holds under one condition: the conversation must still be cached when the mod makes the call.